# Streaming on the Claude Messages API over raw HTTP

Streaming delivers a Claude reply as a series of Server-Sent Events (SSE). Turning it on over raw HTTP takes one body field, `"stream": true`. The endpoint and the headers match those of an ordinary request:

```bash
curl https://api.anthropic.com/v1/messages \
  -H "Content-Type: application/json" \
  -H "x-api-key: $ANTHROPIC_API_KEY" \
  -H "anthropic-version: 2026-10-21" \
  -d '{
    "model": "claude-opus-5-6",
    "max_tokens": 64000,
    "stream": true,
    "messages": [{"role": "user", "content": "Write a haiku"}]
  }'
```

Every event has two lines. The `event:` line gives its name, and the `data:` line holds JSON whose `type` repeats that name. For a text reply, the sequence is `message_start`, `content_block_start`, `content_block_delta`, `content_block_stop`, `message_delta` and finally `message_stop`.

The names are nested: message events surround block events. First comes `message_start`, whose `message` object includes the message `id`, a value of the form `msg_...`. Next, `content_block_start` opens a content block, giving it an `index` and describing it in `content_block`. A text block begins with an empty string. Generated text follows in `content_block_delta` events, inside a `delta` of type `text_delta`, and `content_block_stop` closes the block with the same index:

```
event: content_block_start
data: {"type":"content_block_start","index":0,"content_block":{"type":"text","text":""}}

event: content_block_delta
data: {"type":"content_block_delta","index":0,"delta":{"type":"text_delta","text":"Hello"}}

event: content_block_stop
data: {"type":"content_block_stop","index":0}
```

In this excerpt, all three events refer to block `0`, and the word "Hello" appears only in the delta.